**Q: I've plotted the confusion matrix for my Claude ticket classifier. Looking at it, how can I tell whether it's really separating the categories or effectively guessing?**

Check the diagonal. A confusion matrix counts true labels against predicted labels, and its diagonal holds the correct predictions. The Claude Cookbook guide "Classification with Claude" (May 19, 2024) illustrates this with its Python random classifier on 68 insurance support tickets in 10 categories. That matrix shows predictions scattered across all categories with no meaningful pattern, few correct classifications on the diagonal, and errors distributed randomly.

A structured classification approach should look quite different, with a much stronger diagonal. Counts concentrated there indicate that the classifier is distinguishing the categories rather than guessing. The off-diagonal cells show which categories are still being confused with each other.